**`user.interrupt` versus revoked Google Cloud access**

`user.interrupt` is the event that begins stopping a running Claude Managed Agents (beta) session, and it is sent by itself. It is still required on Claude Models on Google Cloud (Anthropic managed) after Google Cloud access has been revoked, because revocation does not stop the session. The event halts the model response immediately, though a running tool call can complete first. The session then goes `idle` unless a workflow run keeps it `running`. An interrupt ends no workflow run and does not undo what the agent already did or sent.